`claude_insights_resource_access_updated` signals, in the Claude Compliance API feed (`GET /v1/compliance/activities`), that a member's delegated scope for Smart Reports changed. The delegated scope is the directory groups, or the values of one directory attribute, on which the member may run these aggregate usage reports. An organization admin may have set or revoked it. Alternatively, Smart Reports itself, acting as a system actor, revoked it when the member left the organization.